Adding a group of skills along with connectors, commands, and agents can be a single action in claude.ai or the Claude desktop app. All of those parts are bundled into one package, and you add the package as a unit. Any skill that arrives in the bundle follows it when it is turned on or off. Such a package is called a plugin.